Bo, a graduate student, listed five backup models in Claude Code so that an overloaded server would never stall a thesis analysis. After one switch, Bo worries about being stuck on a smaller model for the rest of the day and starts reselecting the main model by hand.

That manual step is unnecessary. With a fallback model chain, set through `--fallback-model` or the `fallbackModel` setting, Claude Code tries the models in order. It uses the fallback model for the current turn only, so the next message tries the primary model first again.

The long list doesn't help either. Claude Code caps chains at three models after removing duplicates and ignores any extra entries, so with five distinct models the fourth and fifth are never tried. Bo should keep the three preferred backups and put the best one first.